A free-form dashboard with charts, KPIs (key performance indicators) and custom Vega-Lite visualizations is a canvas dashboard in the Rill business intelligence platform, and the Claude marketplace's Rill plugin handles it with the rill-canvas skill. Rill's other dashboard type, the interactive explore dashboard, has its own skill in that plugin, called rill-explore.